**How execution is divided inside a Managed Agents session on Amazon Bedrock**

Inside a Claude Managed Agents session on Amazon Bedrock (beta), execution is organized as one primary line of work, possibly joined by child lines. A session with no children still has its single primary one, and another session might have the primary plus several children. Each of these units, primary or child, is called a session thread and is described by the `BetaManagedAgentsBedrockSessionThread` object.